`actor` answers the question of who did the work in a Claude Code Analytics API record: it names the user or API key behind the Claude Code actions. The object has a `type` field with two possible values. A `user_actor` comes with `email_address`, while an `api_actor` comes with `api_key_name` instead. A record for a user who authenticated through OAuth, the most common case, contains an object like this:

```json
"actor": {
  "type": "user_actor",
  "email_address": "developer@example.com"
}
```